The Highspot by Seismic plugin for Claude is aimed at sellers. Its listing in the Claude marketplace says that the plugin embeds Highspot by Seismic tools, insights and agents directly in the AI workflows that sellers use. The goal, as the listing states it, is to accelerate sales velocity and increase productivity so that sellers win more deals.